Priya has two problems on her first afternoon with Claude Code. On her laptop, typing the command returns `command not found`. On her desktop, the tool starts fine but prints an error halfway through a refactor. She wants one place to look both up, but they belong on two different pages.

The mid-session message is a runtime error, so it goes to the Claude Code error reference at code.claude.com/docs/en/errors. That page lists the runtime errors Claude Code displays and how to recover from each. It also covers what to check when responses seem off even though no error appears.

The `command not found` message is an installation error. Those, along with TLS failures during setup, are handled on the separate "Troubleshoot installation and login" page, so Priya takes her laptop problem there.